**Can I copy my whole old Compose directory over the new one?**

*Question:* Over time I've added files to our self-hosted Claude Managed Agents Compose directory and tweaked a few that shipped with the release. For the Docker Compose upgrade, I planned to copy everything across. Any catch?

**Answer:** Yes, because the files fall into different groups. Your settings, `.env` and `compose.config.yaml`, are copied to the new Compose directory. Files that you added yourself get copied as well, and in your own Compose files you should check that relative paths still work from the new location.

Other files that came from the old archive and that you edited are the exception. Make the same edits again in the new release's versions. Overwriting them with the old copies would discard the changes that the new release made.